**Q: We already log prompt content from Claude Code through OpenTelemetry. A colleague says upgrading to 2.1.193 means we'll start getting the model's replies too. True?**

Your colleague is right. Claude Code 2.1.193 added the `claude_code.assistant_response` OpenTelemetry log event, which contains the model's response text. The text is redacted unless `OTEL_LOG_ASSISTANT_RESPONSES=1`, but when that variable is unset it follows `OTEL_LOG_USER_PROMPTS`. As a result, deployments that already log prompt content will start receiving response content on upgrade.

To keep logging prompts-only, set the variable explicitly:

```bash
OTEL_LOG_ASSISTANT_RESPONSES=0
```

In short, `1` logs the response text, `0` keeps prompts-only, and leaving it unset follows your prompt-logging choice.